Duplicate catalog records keep appearing in a public library's system. The cause is retry logic: when the cataloging agent's main conversation reports `model_request_failed_error`, the developer assumes the import died and launches another.

In Claude Managed Agents (beta, header `managed-agents-2026-04-01`) with async tools, imports run as scripts that make tool calls. Two causes of `model_request_failed_error` are documented, and each is an `exhausted` error from a model request: a `session.error` event whose `retry_status` has type `exhausted`. On the primary thread, that makes it a stop, not an error that ends scripts. The scripts stay open with no time limit, their new calls can run, the next message leaves them open, and runtime accrues while they work. The first import was still going. The developer should let it finish, or interrupt the agent to end its scripts before starting over.